An export that arrives after the overnight run can still be picked up: running again for that production day swaps the incomplete record, marked `data_complete: false`, for the full one on the existing dashboard, with no duplicate record or page. Renaming the dashboard is the hazard, since a search by title will miss it; a fresh dashboard is then created and the run reports that fact. This behavior is specified by the `morning-plant-pulse` skill in the Claude for Manufacturing plugin.